A `stop_reason` of `"refusal"` in the Claude Messages API indicates that Claude declined to respond. Recommended handling takes two steps: read the response's `stop_details` field, then retry the request on a fallback model. The value comes on a successful response, so error handling won't catch it. If the request enabled Resumable Messages, the beta feature that lets a turn span several requests, follow that feature's steps for refusals instead.